**I deleted `egress-ca.key` after setup. Am I stuck when the egress gateway certificate for self-hosted Claude Managed Agents on Kubernetes needs renewing?**

No. Renewal generates a fresh certificate authority and gateway key, so the old file is unnecessary. Wait until no session runs, then redo the whole creation step, including the `openssl req` command that writes `egress-ca.key` and `egress-ca.crt`. The one difference is a suffix on the four `kubectl create` lines:

```bash
kubectl -n cma create secret tls cma-egress-ca --cert=egress-ca.crt --key=egress-ca.key --dry-run=client -o yaml | kubectl apply -f -
kubectl -n cma-server create configmap cma-egress-ca --from-file=ca.crt=egress-ca.crt --dry-run=client -o yaml | kubectl apply -f -
GATEWAY_KEY=$(openssl rand -hex 32)
printf %s "$GATEWAY_KEY" | kubectl -n cma create secret generic cma-egress-gateway-key --from-file=gateway-key=/dev/stdin --dry-run=client -o yaml | kubectl apply -f -
printf %s "$GATEWAY_KEY" | kubectl -n cma-server create secret generic cma-egress-gateway-key --from-file=gateway-key=/dev/stdin --dry-run=client -o yaml | kubectl apply -f -
unset GATEWAY_KEY
```

Delete the new `egress-ca.key`, then restart the servers and the gateway.